**Which video resolutions can I pick from in the Zoom Video SDK for Linux?**

The Linux API reference in the Zoom plugin, part of Anthropic's knowledge-work-plugins repository, lists five values for the `ZoomVideoSDKResolution` enum, running from 90P up to 1080P:

```cpp
enum ZoomVideoSDKResolution {
    ZoomVideoSDKResolution_90P,
    ZoomVideoSDKResolution_180P,
    ZoomVideoSDKResolution_360P,
    ZoomVideoSDKResolution_720P,
    ZoomVideoSDKResolution_1080P
};
```

Each value is the enum name followed by an underscore, the number and a capital `P`. The lowest entry is `ZoomVideoSDKResolution_90P` and the highest is `ZoomVideoSDKResolution_1080P`. The list goes straight from `ZoomVideoSDKResolution_360P` to `ZoomVideoSDKResolution_720P`, with no value between them. The two remaining steps at the low end are 90P and 180P.